**Q: I sorted the leftover failures from our Claude app's eval into artifact gap, grader disagreement, harness/infra, structural and variance. A handful fit nowhere. Should I pick the closest category so the table is complete?**

Leave them out of the five buckets. A failure that matches none of those root causes is a signal in its own right: the artifact you have been tuning may not be the bottleneck for that slice of cases. Forcing such a failure into the nearest bucket would hide that signal and hand it a remedy meant for a different cause. For that slice, the better step is to consider changing the target of the hill-climb.